Two receipts from Anthropic landed in Devon's inbox in the same month. Devon, a game developer with Claude Max bought on the web, suspects that he was billed twice.

The likelier cause is usage credits, which he had enabled. On Claude Pro, Max, and Ultra plans, every usage credit purchase is charged separately from the subscription and comes with a receipt of its own. That covers credits a subscriber adds by hand, purchases made automatically by auto-reload, and any usage bundles bought.

So one of Devon's receipts is for his Max plan, and the other is for usage credits. He may not remember buying any, because auto-reload makes its purchases automatically. He can check both charges by going to Settings > Billing in his Claude account, finding the Invoices section, and clicking "View" next to an invoice.